`lead-triage`, a skill in Anthropic's Small Business plugin, ranks HubSpot leads worth calling and can propose calendar times for those calls. Proposing is as far as it goes without permission. One of its approval gates, the limits it sets on Claude's actions, reads: "Never create calendar events until approved by the user." Claude is instructed to suggest slots and to wait for the user's approval before any event is created.